**Newbie question: someone called a request setting "deprecated"**

*Hey all, second week using the Claude API. In a meeting a senior dev said one of our request settings is deprecated. I thought that word was for old models. Did I mishear?*

You heard correctly. Anthropic deprecates API request parameters as well as models. It happens occasionally, when a parameter no longer applies to current models. The sampling parameters `temperature`, `top_p` and `top_k` are the case to check for in your code. API version `2026-10-21` removed them and returns a 400 error for them. Earlier versions return that error for non-default values on Claude 4.7 and later models and Claude Mythos Preview. The recommended fix is to omit them and guide the model with prompting.